**Which environment variables and system properties does the Anthropic Java SDK read for the key and the endpoint?**

The client has three options for credentials and the base URL. You can set each one through a builder method, a Java system property or an environment variable:

| Builder method | System property | Environment variable | Default |
| --- | --- | --- | --- |
| `apiKey()` | `anthropic.apiKey` | `ANTHROPIC_API_KEY` | None |
| `authToken()` | `anthropic.authToken` | `ANTHROPIC_AUTH_TOKEN` | None |
| `baseUrl()` | `anthropic.baseUrl` | `ANTHROPIC_BASE_URL` | `"https://api.anthropic.com"` |

Only the base URL, the address the client sends Claude API requests to, has a default. Neither the API key nor the auth token has a default value. `AnthropicOkHttpClient.fromEnv()` builds a client from the properties or variables, and the methods are available on `AnthropicOkHttpClient.builder()`.